On a university lab's own cluster, an experiment-planning agent reports that the folder of past protocols isn't there. The session was created with the notes attached, and the sandbox is served by the `ant` command-line worker.

That worker is the cause. The notes are a Claude Managed Agents memory store (public beta), persistent text files that appear at `/mnt/memory/<store-name>/`, and the `ant` CLI worker does not mount stores. On a `self_hosted` environment the job falls to the SDK worker, `EnvironmentWorker`, available in Python, TypeScript and Go. It downloads each attached store to that path and keeps the copy synced on an interval. The lab should run its sandbox with `EnvironmentWorker` in any of those three languages.

Check the platform before switching: memory stores are not available on self-hosted environments on Claude Platform on AWS or on Claude Models on Google Cloud (Anthropic managed).